**Why the in-sandbox Python client needs no credential**

A Python entrypoint in a per-session Claude Managed Agents (beta) self-hosted sandbox creates its client with no key or token. Authentication comes from `ANTHROPIC_WORK_SECRET`, the session's secret that the launcher placed in the environment, and the session details come from the other forwarded `ANTHROPIC_*` variables. Inside an async function, the setup is:

```python
async with AsyncAnthropic() as client:
    worker = EnvironmentWorker(client, workdir="/workspace")
    task = asyncio.create_task(worker.handle_item())
    await task
```

The call that reads those variables is `handle_item()` with no arguments. Import its class with `from anthropic.lib.environments import EnvironmentWorker`.